**Q: Doesn't the beta user profiles resource in the Ruby SDK attach its own beta value automatically? And is it still shaped differently from the regular one?**

No on the first point, and mostly no on the second, as of Anthropic Ruby SDK 2.18.0 (2026-12-07). In that release the beta user profiles resource stopped sending a beta value by default. It took on the same fields as the generally available resource, plus `policy_attestations`, and it kept the enrollment URL method.

The release also added eligibility list methods (list, retrieve and download), the fields `programs`, `enforcement_status` and `enforcement_actions`, and a filter on enforcement status when listing. Reading or writing `policy_attestations` requires passing the beta value `platform-efs-attestation-2026-11-05`.